**Q: I've run plant integrations for years, and my sense is that reading a database replica is riskier than wrapping a documented API. Does Claude for Manufacturing rank them that way?**

Yes, the API comes first. The custom-connector skill's access ladder puts a documented API with a scoped custom MCP (Model Context Protocol) wrapper at Tier 3, and a read-only database view or replica at Tier 4. Both have medium build cost.

Tier 3 is real-time and maintained by you. API access may be a paid license tier, rate limits apply, and the vendor may deprecate the API.

Tier 4 is near-real-time and maintained by you and the customer's database administrator (DBA). Schema changes break it silently, and it may void vendor support.